**Can a shell command in a Code session reach other hosts when Claude Desktop on 3P is locked down?**

On some devices it can. Under the Locked down security profile for Claude Desktop on third-party (3P), the example configuration for maximally restricted environments, Code sessions run shell commands unsandboxed in two situations: on Windows, and on Linux when Claude Code's sandbox dependencies are missing. An unsandboxed command can reach any host that your network allows, even though the profile sets `allowedEgressHosts` to `[]`. To prevent that, turn off Code on those Windows devices and on the Linux devices that lack the sandbox dependencies.